**`pricing.models` and `pricing.session_runtime_per_hour`**

A self-hosted Claude Managed Agents server uses these settings to compute a session's cost for session budgets. `pricing.models`, which goes only in the settings file, maps a model ID to its `input` and `output` prices in US dollars per million tokens. It defaults to Anthropic's list prices as of the server's release, and omitted models keep their defaults. `pricing.session_runtime_per_hour` is the price in US dollars per hour that a session runs. Its default is `"0"`, and its environment variable is `CMA_PRICING__SESSION_RUNTIME_PER_HOUR`.